**We've been running on workspace API keys for a good while, and I just noticed Anthropic added personal and service account keys to the Claude Console. Our old keys are still supported, aren't they?**

Yes. Anthropic's changelog entry announcing the new key types says, "Workspace API keys remain supported as a legacy option." They exist alongside the two newer kinds in the Claude Console: personal keys, which act as the user who created them, and service account keys, which act as a service account. Both newer kinds have the same permissions as the account they act as, and they let admins track usage per account. Workspace API keys carry the legacy label, but support for them continues.